A systems administrator at a logistics company is refreshing forty laptops and wants employees to carry their own Claude conversations across in a zip file. The company runs Claude Desktop on third-party (3P) with managed configuration, where export and import are both off by default.

Before changing anything, she reviews what can leave and enter a device through these features. She then sets `claudeAiImport` in the managed configuration to:

```json
{"enabled": true, "exportEnabled": true}
```

She keeps any fields that were already set in `claudeAiImport` alongside these two. If `allowedOrganizationUuids` is among them, import from a file is turned off, and a copy is the way to move the data. With the settings on, she sends users the export steps, and they do the rest themselves. Each old device keeps its data until it is removed.